Marcus runs workplace tools at an architecture firm. He has noticed that some colleagues link their work mailbox and shared drive to personal Claude accounts they opened years ago, and he would like those links made only from the firm's own accounts.

Centralized management, in beta on Enterprise plans, has a setting for this in the parent organization console at admin.claude.com, where company-wide settings are managed. On the Domains page, which holds the company's verified email domains, Marcus turns on Restrict verified-domain connectors to your enterprise. It stops Claude accounts outside the enterprise from connecting supported connectors, such as Google Drive, Gmail, Microsoft 365, and Slack, with an email on those domains. He needs a parent owner or admin role to do it, because child organization admins can't see or change parent-level settings.